**XML tags and simple prompts**

XML tags might not bring dramatic improvements when added to a simple prompt for Claude. The tags are delimiters, markers such as `<data>` and `</data>` that separate the parts of a prompt, and they are most useful with large amounts of data, several distinct kinds of content, or inserted text that could be confused with instructions. They can still add clarity to smaller inputs, so a modest gain on a simple prompt is within expectations.